The Google Cloud BigQuery connector for Claude provides five tools, which its Claude marketplace listing names in this order:

```
list_dataset_ids
get_dataset_info
list_table_ids
get_table_info
execute_sql
```

Two of the tool names refer to datasets and two refer to tables, with a `list_` tool and a `get_` tool in each pair. The fifth name, `execute_sql`, refers to SQL.